To be safe, the developer of a library's reading-list builder wrote a rule: on any unfamiliar status, abandon the conversation and open a replacement. Patrons now occasionally receive two lists.

The unfamiliar value is `rescheduling`. Claude Managed Agents (beta) puts a session in that status after a transient error, and the session retries automatically. Opening a second session at that moment duplicates work that the first one is already retrying. The status that signals a real failure is `terminated`, which follows an unrecoverable error and means that the session has ended. Archiving also produces `terminated`, so sessions the app archived itself shouldn't be counted as failures. A better rule keeps waiting during `rescheduling` and considers a replacement only when a session that nobody archived reaches `terminated`.